**How much can I steer what a dream keeps or throws out?**

*I only care about coding-style preferences, and a few notes must survive untouched.*

Set the optional `instructions` field (`Instructions` in the C# and Go SDKs) when you create the dream. A dream is the research-preview Claude Managed Agents job that builds a reorganized memory store from an existing store and past sessions, and `instructions` applies across its whole pipeline. It shapes what gets read closely, what gets merged or dropped, and how the output store is structured.

Write high-level guidance: focus areas, content to preserve unchanged, or conventions to apply across the store. For your case, start from "Focus on coding-style preferences; ignore one-off debugging notes." and add which content should be preserved unchanged.